Wen, a platform engineer, keeps a second terminal open beside Claude Code and manually runs a helper script each time a session begins and each time Claude changes a file. He wants those steps to happen without him.

Claude Code hooks fit this need. A hook runs something of yours at a fixed point in Claude's loop, such as before or after a tool call, when Claude tries to stop, or when a session starts. What it runs can take four forms:

- A shell command, which is the usual case
- A POST to an HTTP endpoint
- A tool call on one of your MCP servers
- A `prompt` or `agent` hook, which lets a model decide

Wen's helpers are local scripts, so shell commands suit them. He configures them under the `hooks` key in `.claude/settings.json`, one at session start and one after the tool calls that edit files.